Leila, a platform engineer at a furniture manufacturer, inherited an agent on AWS from a teammate who left no notes. She wants to see where one of its runs points for skills and how its tools are configured.

Get Session (Amazon Bedrock), in the beta Claude API, shows both. It retrieves a Managed Agents session with `GET /anthropic/v1/sessions/{session_id}`, and the session's `agent` object has `skills` and `tools` arrays. The sample response contains:

```json
"skills": [
  {
    "path": "/opt/company-skills",
    "type": "sandbox_path"
  }
],
"tools": [
  {
    "configs": [],
    "default_config": {
      "enabled": true,
      "permission_policy": {
        "type": "always_ask"
      }
    },
    "type": "agent_toolset_20260401"
  }
]
```

The skill entry is a `sandbox_path` with a `path`. The tool entry is an `agent_toolset_20260401` with an empty `configs` array and a `default_config` that is enabled and uses the `always_ask` permission policy. Leila inspects those same fields in her own session.